An embedded firmware company reviews its code before each release, and missed defects hurt it more than a larger bill does. Its review tool runs Claude Opus 5.5 at `high` effort, and the engineers want to know what paying more would buy.

Claude Fable 5.2, the frontier model, running alone with no subagents is the candidate to test. On Anthropic's internal defect-search benchmark, at efforts from `low` to `high`, it scored 1.6 to 5.9 points higher than Claude Opus 5.5 alone at `high`, for 1.5 to 2.4 times the cost. It scored 3.2 to 7.5 points higher than with Claude Sonnet 5.5 subagents (lower-cost workers that take delegated parts), for 2.2 to 3.4 times the cost. The engineers should run Fable 5.2 across effort levels on their own firmware tasks and decide whether those points justify the multiple.